A session transcript in Claude Managed Agents stays stored until you delete it, because sessions are stateful resources. Apart from self-hosted Managed Agents under Legacy ZDR, zero data retention (ZDR) eligibility doesn't extend to the feature that lets agents reach OAuth-protected MCP servers as themselves, with no secret to store. That feature is workload authorization grants (WAG), in beta on the Claude API and available by request.